**My sister runs a bakery and isn't very technical. Someone told her Anthropic was holding free in-person sessions around the Claude for Small Business update. Was that right?**

It was. When Anthropic announced that Claude for Small Business had added 27 new integrations, it said that free workshops in 10 US cities would run through the fall. The same announcement mentioned a second format as well, partner webinars, which were also set to run through the fall. The update those sessions accompanied brought Claude for Small Business, a plugin for Claude Cowork, to 43 workflows and added integrations with tools such as Shopify, Xero, Gusto and Square.